**What number should I put in `budget_tokens` for Claude Sonnet 4.5? I was going to try 500 to keep costs down.**

500 is too low: the minimum is 1024 tokens. On models that use manual extended thinking, meaning the Claude 4.5 models (Claude Haiku 4.5, Claude Sonnet 4.5, Claude Opus 4.5) and earlier, `budget_tokens` controls how many tokens Claude can spend on reasoning. The smallest setting looks like this in Python on Amazon Bedrock:

```python
additional_model_fields["thinking"] = {
    "type": "enabled",
    "budget_tokens": 1024
}
```

Complex problems might need more than the minimum. Let your evaluations determine the right budget for your use case, keeping in mind that you pay for all thinking tokens.